**Q: My cost tracker for the Claude Messages API only sums the token fields in `usage`. Will it be accurate now that web search is on?**

It will come up short, because web search usage is charged in addition to token usage. The `usage` object reports searches beside the token counts, under `server_tool_use`. A response with one search looks like this:

```json
{
  "usage": {
    "input_tokens": 105,
    "output_tokens": 6039,
    "cache_read_input_tokens": 7123,
    "cache_creation_input_tokens": 7345,
    "server_tool_use": {
      "web_search_requests": 1
    }
  }
}
```

Have your tracker read `web_search_requests` as well and price it separately. On the Claude API, the rate is $10 USD per 1,000 searches, and the token fields continue to be billed at standard token costs.